# Decision guide: should Claude Code's browser sign-in keep a refresh token?

This choice arises when a connection's sign-in flow is `broker` (Microsoft Entra sign-in through the operating system's identity broker) and an administrator has turned on **Allow Claude Code to sign in with the browser instead of the Entra broker** for Claude Code managed from the Enterprise Admin Console. Storing no refresh token has a cost: developers sign in again each time the token expires.

For a gateway or an Amazon Bedrock proxy, consider where the credential sits. The browser sign-in stays on the developer's computer, along with a refresh token if Entra returns one. Linux and Windows keep it in `.credentials.json`, which is unencrypted, although some Windows computers use Windows Credential Manager instead.

The fields that prevent storage are on the **Connection** page, and they differ by sign-in type:

| Sign-in type | Change that stores no refresh token | Effect on Claude Desktop |
| - | - | - |
| Gateway or Amazon Bedrock proxy | Fill in **Scopes** without `offline_access`. If **Bearer token** is **Access token**, turn off **Append offline_access** too. | **Scopes** applies to Claude Desktop as well. |
| In-app Workforce Identity | Turn on **Omit offline_access**. If **Scopes** is filled in, leave `offline_access` out. | **Scopes** applies to Claude Desktop as well. **Omit offline_access** doesn't change its sign-in while the flow is `broker`. |
| In-app Entra ID | No field does this. | There is no field to change. |

In-app Entra ID sign-in offers no choice because its scopes are fixed and include `offline_access`. With that sign-in type, Claude Code stores the refresh token that Entra returns.